**Tools** is the Inspector tab for spotting failing or slow tools in a Claude Managed Agents session. For every configured tool it shows call counts, failures and median duration, and it can jump to any call. The neighboring **Events** tab lists raw events in server order with JSON per event, and its **Deltas** view covers messages that streamed while the page was open. The Inspector is a side panel of the Console session viewer, restricted to Developers and Admins.